**Code review: retry and timeout settings around `Messages.Create` in C#**

The pull request adds this code, which uses the Anthropic C# SDK. The variable `parameters` is a `MessageCreateParams` with `MaxTokens = 1024`.

```csharp
AnthropicClient client = new();

for (var attempt = 0; ; attempt++)
{
    try
    {
        return await client.Messages.Create(parameters); // 10-minute timeout
    }
    catch (AnthropicException) when (attempt < 3)
    {
        await Task.Delay(1000);
    }
}
```

**The loop duplicates built-in behavior.** The SDK has retry logic of its own, and its count is set with `MaxRetries`. Replace the loop with `new() { MaxRetries = 3 }` on the client, or with `WithOptions` if only this call needs the higher count.

**The fixed delay ignores the server's signals.** The SDK waits for the period given in the `retry-after` header, or else uses a short exponential backoff. It also honors `x-should-retry`: if a response includes that header, set to `true` or `false`, the header decides on a retry instead of the HTTP status. The hand-written loop would retry even a response marked `false`.

**The inline comment is wrong.** Ten minutes is the default for non-streaming requests, but a `MaxTokens` value below 20,000 shortens it, down to 30 seconds. If a known limit is wanted, state it with the `Timeout` option, a `TimeSpan` accepted on the client or per call.

Suggested replacement:

```csharp
return await client
    .WithOptions(options =>
        options with { MaxRetries = 3, Timeout = TimeSpan.FromSeconds(42) }
    )
    .Messages.Create(parameters);
```

`WithOptions` does not change the original client, so other calls made through `client` keep their defaults.